File upload parameters in the Anthropic Ruby SDK, such as `file:` on `anthropic.files.upload`, take several kinds of value: raw contents, a `Pathname`, a `StringIO`, an `Anthropic::FilePart`, or a raw `IO` descriptor. The last one carries a cost. With a raw `IO`, retries are disabled, because the library can't determine whether the descriptor refers to a file or to a pipe, and a pipe can't be rewound.

```ruby
anthropic = Anthropic::Client.new
file_metadata = anthropic.files.upload(file: File.read("/path/to/file"))
```